**The service isn't public until next week**

Dmitri, a platform engineer with full Claude Tag management permission, wants the admin setup finished today. The networking team won't expose his token-verifying proxy to the internet for several days, so no outside test could reach it.

Claude Tag allows a gateway, the service that stands between Claude and internal systems, to be connected without the connection check when it can't be reached from the internet yet. In the **Connect a gateway** dialog, Dmitri does three things:

1. Selects **Skip the check**.
2. Types a **Reason for skipping**, such as "public access not open yet".
3. Clicks **Connect without the check**.

Afterward, the **Gateways** table shows the **Connection check** result as **Skipped** rather than **Passed**. The reason he typed appears under that result's **Details**.